**Q: My CLI tool should print one screenful of Claude Message Batches and wait for Enter before fetching more. How do I stop the Python SDK from running through everything?**

Skip the `for` loop over the `list()` result, since that loop auto-paginates, and hold on to the page object instead. In the Anthropic Python SDK, a page offers `has_next_page()`, `get_next_page()` and `next_page_info()` for manual control. Its items are in `.data`, and its cursor is `.last_id`.

```python
first_page = client.messages.batches.list(limit=20)
for batch in first_page.data:
    print(batch.id, batch.processing_status)

if first_page.has_next_page():
    input("Press Enter for more")
    second_page = first_page.get_next_page()
```

Here `first_page.data` is the right thing to read, because you want only the current page's batches. If you need the cursor value, read `first_page.last_id`.